An old Windows desktop in the back office of a print shop is the only spare machine for a trial in which Claude calls a private job-queue server. Typing `openssl` in PowerShell gives a command-not-found error, and the developer wants a full checklist before going further.

The quickstart for MCP tunnels on Claude Platform, in research preview, asks the following of the host machine:

- Docker and Docker Compose
- outbound internet access
- OpenSSL 1.1.1 or later, used to generate a certificate authority and a server certificate

The error has a simple cause. On Windows, OpenSSL is a separate install, and the `openssl` binary must be on the `PATH`. Had the spare machine been a Mac, OpenSSL would already be there, as it is on most Linux distributions. The version still has to be 1.1.1 or newer.